A meeting-summary product shows every new account the same button for paying for AI usage through the customer's own Claude organization. The developer writing the signup flow wonders whether any accounts should never see it.

That button starts Linked billing, a beta feature of Claude Platform OAuth, and Anthropic names a group to exclude. Don't offer it to any customer who requires HIPAA, FERPA, or customer-managed encryption key (CMEK) coverage for the usage in question. Requests billed to a customer still execute in the app owner's organization, under the owner's data retention and encryption keys. The customer's own business associate agreement and CMEK don't reach them, even though the customer pays. A practical step is to ask about those three kinds of coverage during signup and hide the link button whenever the answer to any of them is yes.